**Tabnine's vision of multiple specialized models**

Tabnine, an AI coding assistant, envisions a future in which development teams use multiple specialized AI models, with different models serving different coding tasks. As described in Anthropic's case study, Tabnine aims to be the intelligent interface that orchestrates those models, and it expects Claude to play a central role. This is the company's stated aim for the future rather than a reported result.